Months after a university library linked its catalog server to Claude, the campus network group introduces a proxy that decrypts outbound traffic. The library's developer revoked the setup credential long ago and reasons that the setup container no longer needs any changes.

That reasoning doesn't hold for an MCP tunnel in Claude Enterprise when the setup component created the running install's certificate authority (CA). In that case, the developer picks images as though a setup token were still in use, even though it has been revoked. A later setup run can fail if it lacks the forward proxy's CA.

In practice, `tunnel-gateway`, the image that runs the setup component, gets the forward proxy's CA under either inspection choice. If the tunnel client is exempt from inspection, it is the only image to rebuild. If the forward proxy inspects all connections, `tunnel-client` gets the CA as well.